**Test again** is the button to click in the Claude Console's **Connect storage** dialog after you fix a setup problem with customer-owned Amazon S3 storage for Enterprise Frontier Safeguards (in beta). If the dialog is already closed, click **Finish setup** in **Storage destinations**, then click **Test setup**. Tell your Anthropic account team if the test keeps failing after the fix.